Limiting a legacy Cowork command to npm commands and file reading is written as `Bash(npm:*), Read`. A broader set that adds writing and editing, with Bash limited to git commands, is `Read, Write, Edit, Bash(git:*)`. Granting one particular MCP tool uses an array, `["mcp__plugin_name_server__tool_name"]`. Each of these is a value that the create-cowork-plugin skill, in Anthropic's knowledge-work-plugins repository, gives for a command's `allowed-tools` frontmatter field.